**Q: One of our end customers closed their account. How do we remove their user profile?**

Send a `DELETE` request to the profile's path. The beta User Profiles API on platform.claude.com, which platforms use to register the end customers they serve, calls this operation Delete User Profile:

```
DELETE /v1/user_profiles/{user_profile_id}
```

Replace `{user_profile_id}` with the ID of the profile that represents the departing customer. An end customer closing their account is the example that the API reference itself gives for when a platform would delete a profile. To confirm which profile you are removing, a `GET` on the same path shows the details stored for it.